Claude Platform on AWS is one of three platforms that list pre-4.6-generation Claude models under an ID with no snapshot date. The other two are Microsoft Foundry and Amazon Bedrock (`bedrock-mantle`). Amazon Bedrock (`bedrock-runtime`) does not follow them: its IDs for these older models keep the date, as in `anthropic.claude-haiku-4-5-20251001-v1:0` for Claude Haiku 4.5. Each of the three platforms has a model table that gives the ID to use.